**Auth modes of an `anthropicAws` upstream**

The `auth` block of a Claude apps gateway `anthropicAws` upstream, which reaches Claude Platform on AWS, supports two modes: an API key or SigV4. `auth.api_key` is sent as `x-api-key` and is not a bearer token. When SigV4 credentials are set as well, the API key takes precedence. Leaving the block empty uses the AWS SDK's default credential chain, the same one the Amazon Bedrock upstream uses. The provider needs Claude Code v2.1.198 or later.

```yaml
auth:
  api_key: ${ANTHROPIC_AWS_API_KEY}   # sent as x-api-key
# OR SigV4 via the AWS default credential chain:
# auth: {}
```